**AI Fluency Index: the five least common behaviors**

The AI Fluency Index, published by Anthropic in February 2026, measured 11 fluency behaviors in 9,830 Claude.ai conversations. The five at the bottom of its ranking, with the share of conversations showing each, were:

- Identifies when AI might be missing context: 20.3%
- Defines audience for the output: 17.6%
- Questions when AI reasoning doesn't hold up: 15.8%
- Consults AI on approach before execution: 10.1%
- Checks facts and claims that matter: 8.7%